A finance lead's company already has a spending commitment with Anthropic. Now the legal department wants a new platform for its matters, and she wonders whether this needs fresh budget or can draw on what the company has already committed.

The platform in question is Legora, a legal work platform powered by Claude, and it is available through the Claude Marketplace. Its listing explains under "How to buy Legora" that an organization with an existing Anthropic commitment can apply that commitment to the purchase. The condition is that the commitment already exists, which is true for her company. For the next step, the listing says, "Contact our team to find the right path for your organization," so she reaches out to work out the route that fits.